# Partial revocations: choosing the follow-up request

Sending `user_profile_id` to the Claude Platform OAuth revocation endpoint (beta) asks it to end all of your app's connections on one user profile. Two failures can leave that job half done, and each has its own follow-up. The TypeScript function below picks it.

```ts
type Failure = "503" | "too_many_connections";

function followUp(failure: Failure, hoursSinceFailure: number) {
  if (failure === "503" && hoursSinceFailure < 24) {
    return "resend user_profile_id";
  }
  return "send each stored connection_id";
}
```

**After a `503`.** The request stopped partway and wasn't reversed, so the connections it ended remain ended. Resending the same `user_profile_id` with a new client assertion within a day completes the work. Suppose that the profile had connections A, B, and C and the failed call ended A. The retry's `revoked_connection_ids` lists B and C only, so don't read A's absence as a sign that it's still active.

**After more than a day.** A late `user_profile_id` retry would still end B and C. It wouldn't revoke what remains of A, such as its OAuth tokens. Sending each stored `connection_id` covers that, and requests of that form can be retried at any time.

**After "too many connections."** This one arrives as `invalid_request`: the profile has too many connections for a single request. Some might have ended, and the rest need one `connection_id` request each.

Not every `invalid_request` belongs in this function. The same code reports parameter faults that only a corrected request resolves: a malformed ID, a credential in the URL query string, or a body with none or more than one of `token`, `connection_id`, and `user_profile_id`. The per-connection fallback must therefore drop `user_profile_id` from each body.